**Claude did something odd in my Claude Desktop Code tab session and I want to know why. Should I switch to Thinking or Verbose?**

Pick Verbose. That transcript view mode is the one for debugging why Claude took a particular action, since it shows each tool call, file read, and intermediate step as well as Claude's thinking. Thinking mode suits a different need: following Claude's reasoning while tool calls stay collapsed into summaries. Note that Thinking is listed in the menu only after Claude has produced thinking in the session you're viewing. You can cycle between modes with **Ctrl+O** on macOS or Windows.